# How a detection travels through Presien's /loop

Presien's /loop is an intelligence platform for construction and mining sites that uses Claude to reason over safety data. Its architecture can be followed from the machine to the safety manager's desk.

The process begins on the equipment. Presien's computer vision models run on the machines themselves and generate a continuous stream of detection events. Examples include a worker in a blind spot, an excavator operating too close to a boundary, and a vehicle moving without a spotter.

Those events then flow to the cloud. Presien's vision-language model processes them and stores them alongside three other kinds of information: machine telemetry, company safety policies and government regulations.

Claude reaches this stored data through MCP servers. When /loop identifies a cluster of high-risk detections on a site, Claude pulls the relevant events, cross-references them against the company's documentation, and determines what action is needed. The process can also start with a person, since a safety manager may query /loop directly about the highest-risk activities across sites.

Review never pauses, because /loop runs continuously, 24 hours a day, examining events as they happen. It sorts them by urgency: critical detections trigger immediate attention, and the rest are queued for morning review. By the time the safety manager starts the day, the analysis is ready.

Presien CEO Mark Richards has described the cost of error in this setting: "In a safety-critical industry, a hallucinated insight is potentially dangerous."